**Zoom Rivet: are ChatbotClient and TeamChatClient both exported from one import path?**

Not in the multi-client example that ships with the Zoom plugin's rivet-sdk skill in Anthropic's knowledge-work-plugins repository. That example pulls each client from a separate module: the chatbot client comes from `@zoom/rivet/chatbot`, and the Team Chat client comes from `@zoom/rivet/teamchat`. The "two modules" in the pattern's title, Multi-Client Pattern (Two Modules, Two Ports), refers to these two paths.

```javascript
import { ChatbotClient } from "@zoom/rivet/chatbot";
import { TeamChatClient } from "@zoom/rivet/teamchat";
```